**Q: I'm responsible for rolling Claude out to our engineers and our ops staff. How do I control which plugins people get? Some use claude.ai and Cowork, others use Claude Code.**

You'll work with two separate sets of controls. For claude.ai chat and Cowork, an organization Owner gives each plugin one of four settings: **Not available**, **Available to install**, **Installed by default**, or **Required**. The choice is made plugin by plugin and sets its availability for members.

For Claude Code, the controls live in managed settings. There an admin can allowlist or block marketplaces, the sources that plugins are installed from, and can force-install specific plugins.